An average, a growth rate and a total can each be written to a cell as a formula string: `sheet['D20'] = '=AVERAGE(D2:D19)'`, `sheet['C5'] = '=(C4-C2)/C2'` and `sheet['B10'] = '=SUM(B2:B9)'`. The approach labeled wrong does the arithmetic in Python first and hardcodes the outcome:

```python
avg = sum(values) / len(values)
sheet['D20'] = avg  # Hardcodes 42.5
```

Both the wrong and the correct examples come from the `xlsx` skill in the Excel demo of Anthropic's claude-agent-sdk-demos repository.